The defaults of the cease-and-desist, takedown and infringement-triage skills change according to an answer the user gives at setup. That answer places the practice on a spectrum for sending assertion letters, running from aggressive through measured to conservative, and it comes with a question about who signs off on sending each type of letter. In Anthropic's claude-for-legal IP Counsel Plugin (`ip-legal`), this part of the setup is called the enforcement posture.